The Claude Code ROI guide lists four things that a report generated from its prompt template includes. There are Mermaid visualizations covering tool usage, costs and productivity metrics. There is analysis of Linear tickets, which in the guide's sample runs from KAS-10 through KAS-15. The report also gives actionable recommendations based on actual usage patterns, and it contains cost breakdowns with ROI (return on investment) calculations.